A self-hosted Managed Agents worker that presents a Console-generated environment key will not authenticate on Claude Platform on AWS, because the AWS endpoint doesn't accept those keys. The worker has two options there: IAM with SigV4 signing, or an AWS-Console API key. Along with the chosen credential, it needs the managed policy named `AnthropicSelfHostedEnvironmentAccess`.